**What is SEP-990 in the MCP project? Who wrote it, and was it ever accepted?**

SEP-990 is a Model Context Protocol (MCP) proposal titled "Enable enterprise IdP policy controls during MCP OAuth flows". IdP stands for identity provider, the system where a company's users log in. Aaron Parecki (@aaronpk on GitHub) authored it, and it was created on 2025-06-04. It's a Standards Track proposal, its pull request is #646 in the modelcontextprotocol repository, and it lists no sponsor.

Yes, it was accepted: its status is Final. The text now stands as a historical record of the accepted design, so for authoritative requirements you should read the current MCP specification and its changelog.